# Self-check quiz: Claude 2 and Claude 3 model retirements

In these questions, "deprecated" means Anthropic announced a retirement date while the model still worked, and "retired" means requests to the model fail. Dates are for Anthropic-operated platforms such as the Claude API.

**1. Which models shared the January 21, 2025 announcement?**
There were three: Claude 2 (`claude-2.0`), Claude 2.1 (`claude-2.1`) and Claude Sonnet 3 (`claude-3-sonnet-20240229`). They also shared a retirement date, July 21, 2025.

**2. True or false: Claude Opus 3 was deprecated before Claude Sonnet 3.5, so it retired first.**
False. `claude-3-opus-20240229` was deprecated June 30, 2025 and retired January 5, 2026. The notice for `claude-3-5-sonnet-20240620` and `claude-3-5-sonnet-20241022` came on August 13, 2025, yet both retired October 28, 2025.

**3. Name three lifecycle events dated February 19, 2026.**
Claude Sonnet 3.7 (`claude-3-7-sonnet-20250219`) retired, having been deprecated October 28, 2025. Claude Haiku 3.5 (`claude-3-5-haiku-20241022`) retired, having been deprecated December 19, 2025. Claude Haiku 3 (`claude-3-haiku-20240307`) received its deprecation notice.

**4. Which Haiku model stayed available longer, 3 or 3.5?**
Claude Haiku 3 did. Its retirement fell on April 20, 2026, about two months after Claude Haiku 3.5's.

**5. A script still names one of those two Haiku IDs. What should replace it?**
Use `claude-haiku-4-5-20251001`, which Anthropic recommends for both Claude Haiku 3 and Claude Haiku 3.5.

**6. What does the Messages API on the Claude API return for any of these IDs now?**
It returns a 404 `not_found_error`.